**Do I have to repeat my preferences to Claude Tag each time? I figured it starts from zero with every request.**

It doesn't start from zero. When you tell Claude Tag to do something differently, it remembers that for next time. If you ask it to make a recap shorter or to organize it another way, for example, that correction carries forward and you don't need to restate it with each new request.

Anyone on the team can give this kind of direction simply by asking. The corrections add up, so Claude fits your channel better the longer your team works with it.